# Worked example: four weeks of CEO updates in the email-agent demo

The email-agent demo in the anthropics/claude-agent-sdk-demos repository defines actions: specific operations that a user triggers with one click in chat. Each is a TypeScript template with a `config` object and an async `handler(params, context)`. This walkthrough follows "Summarize CEO Weekly Updates" (id `summarize_ceo_weekly_updates`), found in `agent/custom_scripts/actions/summarize-weekly-updates-from-ceo.ts`. It condenses the CEO's weekly update emails, with a focus on key initiatives and decisions.

Suppose `weeksBack` is 4 and four emails match.

**Search.** The handler multiplies weeks by seven, so the Gmail-style query ends in `newer_than:28d`. The CEO address is an assumed example, hard-coded in the template.

```typescript
const query = `from:sarah.chen@company.com subject:"Weekly Update" newer_than:${weeksBack * 7}d`;
const emails = await context.emailAPI.searchWithGmailQuery(query);
```

**Format.** The emails are sorted by `received_at`, newest first. Each becomes a block headed `## Week N (date)`, followed by its subject and body, with `---` between blocks. N is `emails.length - idx`, so the newest of the four is Week 4.

**Prompt.** The prompt embeds those blocks and requests five sections: Key Strategic Initiatives, Important Decisions, Company Performance, Team Updates, and Action Items for Leadership.

**Summarize and post.** The AI's reply comes back as a string, which the handler adds to the chat.

```typescript
const summary = await context.callAgent<string>({
  prompt,
  maxTokens: 2000
});

context.addAssistantMessage(`📊 **CEO Weekly Updates Summary (Last ${weeksBack} weeks)**\n\n${summary}`);
```

**Return.** The `ActionResult` reports `success: true` and the message "Summarized 4 CEO weekly updates from the last 4 weeks". Its `data` holds `summary`, `emailCount` and `weeksBack`.